**Reference card: which `ant` flag acts on what**

The flags below narrow and format what `ant`, the command-line tool for the Claude API, prints. Some act on successful output, some on error responses, and one chooses which events are listed.

| Flag | Acts on | Effect |
|---|---|---|
| `--type` | `ant beta:sessions:events list` | Names one event type to list; repeat it for several |
| `--transform` | Successful output | Picks a value, such as `content.0.text` |
| `--format` | Successful output | `auto` overrides the interactive explorer that list commands open by default in a terminal |
| `--transform-error` | Error responses | Counterpart of `--transform` |
| `--format-error` | Error responses | Counterpart of `--format` |
| `--raw-output` | The selected value | Prints it without quotes |

**Recipe for a readable transcript.** To print both sides of a Claude Managed Agents session as plain text after the agent has replied:

```bash
ant beta:sessions:events list \
  --session-id session_01JZCh78XvmxJjiXVy3oSi7K \
  --type user.message \
  --type agent.message \
  --transform 'content.0.text' \
  --raw-output \
  --format auto
```

Limit: `content.0.text` reaches only the first block of each message's content.

**Recipe for a readable error.** To cut an error response down to the sentence meant for people:

```bash
ant beta:agents retrieve --agent-id agent_011CZZVDfwpymJkThABEftc3 \
  --transform-error error.message --raw-output
```

For an ID that belongs to no agent, the selected field reads `Agent not found.`, printed after the line with the method, URL and status. Limit: if the path handed to `--transform-error` finds no match, the entire response body appears in place of the field.

`--raw-output` appears in both recipes because it unquotes a value chosen by either transform flag.